The crisis support banner in Claude shows resources such as helplines or a safety plan tool. It may appear when a conversation touches on topics that could relate to emotional distress, suicidal thoughts, or self-harm. The banner does not come from Claude directly. A separate detection system is responsible for surfacing it, so it is distinct from the responses that Claude writes in the conversation.